**Brave (AppleScript) for Claude: full tool list?**

The Brave (AppleScript) extension, which lets Claude control Brave Browser through Brave's AppleScript API, provides ten tools. Its Claude marketplace listing on claude.com gives them in this order:

1. `open_url`
2. `get_current_tab`
3. `list_tabs`
4. `close_tab`
5. `switch_to_tab`
6. `reload_tab`
7. `go_back`
8. `go_forward`
9. `execute_javascript`
10. `get_page_content`

Five of the names end in "tab" or "tabs" and deal with tab handling. Three others, `open_url`, `go_back` and `go_forward`, deal with navigation. The last two run JavaScript and read page content.